**Obstacles, blockers and approvals: three categories for Claude Fable 5.2 agents**

An agent on a long task meets interruptions of different kinds, and a system prompt for Claude Fable 5.2 can tell the model how to treat each kind. Anthropic's suggested "Finishing work" section, written to reduce turns that end early, draws the first two categories.

An *ordinary obstacle* is an error, a timeout, a locked file, an empty result or a failing tool. The section asks the model to diagnose it first. If it is not a real blocker, the model should work through it with the access it has: wait and retry, fix the request, or use another tool or source. The same section asks the model to persist while it still owes requested work and to carry on with anything that does not depend on the user's answer.

A *deliberate blocker* is something a person clearly decided on. The suggested wording reads:

```text
If someone clearly decided something is a hard blocker, such as a file marked not to be touched, access that was intentionally withheld, or a safety guardrail, leave it alone, say plainly what you found, and look for another safe way to finish the task.
```

A file that happens to be locked belongs to the first category, and a file marked not to be touched belongs to the second.

The third category is the action that needs approval. The section states that it does not override confirmation on risky or destructive actions. Any approval rules you add should name the specific actions to double-check. In Anthropic's simulated tasks with nobody present to approve, a rule listing "sending messages to people outside this conversation" led Claude Fable 5.2 to hold back about half of its routine requests to colleagues and other teams.

The suggested text is a starting point, meant to be adapted to each use case.